# Going Home, locking, and rotating a simulated iPhone or iPad

To send a simulated iPhone or iPad to Home from Claude Code Desktop, press **Cmd+Shift+H**; to lock it, press **Cmd+L**. Volume is on **Cmd+Up Arrow** and **Cmd+Down Arrow**. These hardware-button keys match the ones in Apple's Simulator app. For a quarter turn clockwise, use **Cmd+Right Arrow** or click the rotate button. All of these controls belong to the iOS Simulator pane, which streams the device beside the conversation and is in public beta on macOS.